The zoom-apps-sdk skill in the partner-built Zoom plugin sets out a three-step learning path through Zoom's sample repositories for Zoom Apps. Step one is `zoomapps-sample-js`, which the skill calls "Simplest, most up-to-date". Step two is `zoomapps-advancedsample-react`, a comprehensive sample covering In-Client OAuth, Guest Mode and Collaborate. Step three is a specialized sample chosen by feature: Layers, Serverless or Camera Mode.